Who spoke, what was said and which tools were requested: an OpenAI-style chat application reads all three from each reply. Those reads continue to work when the application is tested against Claude, since the Claude API's OpenAI SDK compatibility layer gives full support to the matching fields. The speaker is in `choices[].message.role`, the text is in `choices[].message.content`, and tool requests are in `choices[].message.tool_calls`. The neighboring `refusal` and `audio` fields of the same object are always empty.